**Q: Apart from the strategy, backtest and library stuff, are there any status or help tools in Keel for Claude?**

Six such names appear in the Keel plugin's tool list:

```
keel_status
keel_plan_status
keel_ownership_status
keel_doctor
keel_help
keel_feedback
```

Three of them end in `status`: `keel_status`, `keel_plan_status` and `keel_ownership_status`. The other three are `keel_doctor`, `keel_help` and `keel_feedback`. Keel's Claude marketplace page at claude.com/marketplace/plugins/keel lists them by name together with the plugin's backtesting, component, library and strategy tools. Keel itself is a plugin for building and backtesting systematic strategies for Hyperliquid crypto perpetual futures (perps).